Piping a secret in, saving it to disk, and only then launching the worker is an example of how a production container on a self-hosted Claude Managed Agents server can get its work item's secret, which the server accepts for a single session. The container reads its standard input and creates a file that is readable by its own user alone. The path of that file becomes the value of `ANTHROPIC_WORK_SECRET_FILE`. Apply this change at the point where the instructions for self-hosted sandboxes set `ANTHROPIC_WORK_SECRET`.